Claude Managed Agents (beta) is suited to workloads that need long-running execution or stateful sessions. Long-running execution means tasks that run for minutes or hours and involve multiple tool calls. Stateful sessions are those with persistent filesystems and conversation history across multiple interactions. A session here is a running agent instance that performs a specific task within an environment.